Efficient ticket routing, for instance by a Claude-based classifier, can significantly cut the time needed to take a support ticket from start to resolution. How long that should be has no single answer, because industry and complexity make benchmarks vary widely. For issues that are not critical, a ceiling of 24 hours is what many organizations aim to stay below. Support teams track this start-to-finish duration as average handling time.